Six licenses are allowed by default when someone installs community legal skills only for themselves: `MIT`, `Apache-2.0`, `BSD-2-Clause`, `BSD-3-Clause`, `ISC` and `CC0-1.0`. Sharing skills across a firm raises the count to nine by adding `LGPL-2.1-only`, `LGPL-3.0-only` and `MPL-2.0`, described as file-level copyleft that is fine when not distributing. These are the Personal and Firm-internal defaults that the `cold-start-interview` skill of the `legal-builder-hub` plugin writes to the `licenses:` field of `allowlist.yaml`.